**Zoom SDK names change between versions. Does the Zoom plugin for Claude say anything about that?**

It does, in two places in the `general` skill's preflight runbook (`skills/general/RUNBOOK.md` in Anthropic's knowledge-work-plugins repository). The first is a warning that SDK/API names can drift by version, so current names should be validated against the docs or raw-docs before release. The raw docs it points to in the repo are `raw-docs/developers.zoom.us/docs/` and `raw-docs/marketplacefront.zoom.us/sdk/`, and its official checkpoints include https://developers.zoom.us/. The second place is the event and state handling step, which says to document fallback behavior for when API names or fields drift between versions.